A freelance developer maintains a small booking assistant for a hair salon. One morning the owner writes to say that the assistant no longer answers customers, although nobody has touched the code in months. The logs show an error on every request to the model.

The assistant was built on Claude Sonnet 4.5 through the Claude API, and that explains the failure. A Claude changelog entry dated Nov 30, 2026 states that Anthropic has retired Claude Sonnet 4.5 on the Claude API. Requests to that model now return an error instead of a reply, so unchanged code that worked before fails.

The entry tells developers to move any app that still calls Claude Sonnet 4.5 to Claude Sonnet 5.5. For the freelancer, the repair is that move, made in the assistant's own requests.